**Q: I've run parallel agents before. If two threads in a redesigned Claude project edit the same code, I'd expect a plain merge conflict. Is that what happens?**

It is. In redesigned Claude projects (in beta in Claude Code as of September 17, 2026), each thread is a Claude Code cloud session that works on its own branch and its own copy of the repo. The coordinator, which directs the threads, keeps the work organized. If any threads do work on the same code, though, the overlap is resolved as a merge conflict, just as it would be in any other pull request.